A quality manager at a home appliance maker has a pile of free-text repair tickets. Each one is a paragraph written by a different agent, and she cannot count or sort paragraphs. She wants columns such as the part that failed and the customer's complaint.

With Rippit, a plugin on the Claude marketplace, Claude can create AI tables. An AI table reads every record and turns unstructured text, such as tickets, calls and documents, into structured columns. Because every record is read, the resulting table covers the whole set of tickets rather than a sample. The manager can describe the columns she wants to Claude, and Claude can create an AI table in Rippit that fills them in from the ticket text.